Who executes the tool decides where its input gets validated when streaming from Claude in Java. If the application does it, validation comes first: read `stopReason()`, look at the input (cut-off or invalid JSON shows up as `{}`), then run the tool. If the Anthropic Java SDK does it, validation goes in the tool body, since a call with invalid JSON is executed anyway and only calls cut off by `max_tokens` are skipped. That second arrangement is the tool runner's streaming mode, `toolRunner.streaming()`.